To give Claude tools from an external system through a Claude Code plugin, add an MCP server to the plugin. The declaration follows the format of a project `.mcp.json` and goes in a `.mcp.json` file at the plugin root. You can nest servers under `mcpServers`, or leave that wrapper out and start with the server name:

```json
{
  "db": {
    "command": "node",
    "args": ["${CLAUDE_PLUGIN_ROOT}/server.js"]
  }
}
```